A `wait` call made through `WaitTool20261101`, the wait tool of the Claude Messages API, needs an answer in the developer's next request. That request carries a `tool_result` for the `wait` call itself. It also carries every result that is ready, each sent as a `tool_result` whose `tool_use_id` is that of the call the result belongs to. The model calls this tool when it has nothing to do until a running tool call has a result.